Token endpoint discovery for Claude Managed Agents workload authorization grants (beta, by request) relies on the metadata that MCP authorization defines. Anthropic reads that metadata to find where to send the grant, a short-lived JWT identifying an agent and its organization. When the protected resource metadata lists several authorization servers, Anthropic uses the first one in the list.